A transformation lead at an insurance company got the leadership team to sign off on an AI budget after a slide full of upside, and she now worries they will lose interest at the first setback. Anthropic's Enterprise AI Transformation Guide calls executive alignment critical and says leaders must understand both sides. The opportunities include the potential for 20-30% gains in productivity, speed to market, and revenue, a figure the guide attributes to PwC. The challenges include substantial upfront investments, cultural resistance, and organizational change barriers. The guide also says alignment extends beyond initial approval to ongoing support through implementation challenges, which it calls inevitable. Her next briefing should therefore present the costs and the likely resistance next to the PwC estimate, and ask executives to stay involved after approval.